Plan mode in the desktop app's Code tab and in VS Code changed in Claude Code 2.1.332. When no auto mode safety check can judge a command, plan mode now asks the user for approval instead of refusing the command. The change covers plans that were entered from Manual mode or from Accept edits mode.